Merely listing directories in a CLAUDE.md file is worth half marks, 10 out of 20. Explaining the key directories, documenting how modules relate, identifying entry points and describing data flow where it is relevant together form the clear codebase map that earns all 20. Between those sits 15, for a good overview of structure that has minor gaps. Vague or incomplete descriptions get 5, and a file silent on architecture gets 0. In the CLAUDE.md Management plugin's claude-md-improver skill, this rubric criterion is called Architecture Clarity.